Kenji saw that a shell command Claude ran couldn't open his AWS folder, so he was surprised when Claude later displayed a file from `~/.aws` while answering a question.

In Claude Code, the list of credential locations hidden by default belongs to the Bash sandbox (macOS, Linux, and WSL2, v2.1.341 or later) and applies only to sandboxed commands. Claude's Read tool, unsandboxed retries, and other things that run outside the sandbox can still read those locations. A repository Kenji trusts can also read them through its hooks and MCP servers.

To block the Read tool, he adds a permission deny rule, a settings rule that forbids a tool from using a path:

```
Read(~/.aws/**)
```

He also checks the hooks and MCP servers of repositories he trusts, because they run outside the sandbox.